`prefix_mismatch_behavior` determines how the Claude API responds when Claude Haiku 5.5 receives a replayed thinking block and the conversation before that block has been edited. That comparison is the prefix check of preserved thinking. In observations on 2026-10-14, the value `"error"` produced a 400, `"drop_block"` dropped the block with reason `prefix_binding_mismatch`, and an unset field produced a `thinking_mismatch_allowed` entry. Claude Haiku 4.5 has no such check, which means code that edited history without trouble on that model can break after a move to Claude Haiku 5.5.